**Q: Service account added to a workspace. Where do I see which role it got?**

Read `workspace_role` on the `platform_service_account_workspace_member_added` activity, which the Claude Compliance API returns from `GET /v1/compliance/activities`. This activity records that a service account was added as a member of a workspace, and `workspace_role` is the role it was given there, for example `workspace_developer`. The same record identifies the account in `service_account_id` (a tagged ID) and the workspace in `workspace_id`.

```
GET /v1/compliance/activities?activity_types[]=platform_service_account_workspace_member_added
```

The `workspace_role` field is both optional and nullable, so your parser should accept a record where it is missing or `null`. A later change to the role is logged under another activity type, `platform_service_account_workspace_member_updated`.